Saying no to a discount, an exception or a requested feature begins with recognizing what the customer asked for and why they asked. The decision is then stated honestly and explained in a way that isn't dismissive. Where alternatives are possible they are offered, and the message keeps future conversation open. The customer-support plugin in Anthropic's knowledge-work-plugins repository gives Claude this pattern through the `/draft-response` skill.